The `Update` method under `client.Beta.Vaults.Credentials` (Anthropic Go SDK, beta) rotates an existing Claude Managed Agents vault credential in place, for instance after a token refresh. It takes `credential.ID` as an argument and the vault's ID as `VaultID` in the params. For an MCP OAuth credential, the request can carry just `AccessToken`, `ExpiresAt` and `Refresh.RefreshToken`.

```go
_, err = client.Beta.Vaults.Credentials.Update(ctx, credential.ID, anthropic.BetaVaultCredentialUpdateParams{
    VaultID: vault.ID,
    Auth: anthropic.BetaVaultCredentialUpdateParamsAuthUnion{
        OfMCPOAuth: &anthropic.BetaManagedAgentsMCPOAuthUpdateParams{
            AccessToken: anthropic.String("xoxp-new-..."),
            ExpiresAt:   anthropic.Time(time.Date(2026, time.May, 15, 0, 0, 0, 0, time.UTC)),
            Refresh: anthropic.BetaManagedAgentsMCPOAuthRefreshUpdateParams{
                RefreshToken: anthropic.String("xoxe-1-new-..."),
            },
        },
    },
})
```